Hookify `file` event rules match Edit, Write and MultiEdit operations. For these rules, the writing-hookify-rules skill in Anthropic's hookify plugin lists four groups of common regex patterns. Debug code covers `console\.log\(`, `debugger` and `print\(`. Security risks cover `eval\(`, `innerHTML\s*=` and `dangerouslySetInnerHTML`. Sensitive files cover `\.env$`, `credentials` and `\.pem$`. Generated files cover `node_modules/`, `dist/` and `build/`.

```markdown
---
event: file
pattern: console\.log\(|eval\(|innerHTML\s*=
---

Potentially problematic code pattern detected!
```